After a phone call, commercial roofer Sam typed "budget approved" into a prospect's notes in HubSpot. He wants to know whether that phrase will lift the prospect up his call list.

It can, but only if the note's text is actually read. The HubSpot reference in the lead-triage skill, from Anthropic's small-business plugin, explains that note bodies are engagements and never arrive with the contact property pull. The `num_notes` field only says a note exists, so a count alone cannot fire the keyword signal.

To get the text, the skill pulls notes via the contact → notes association and reads `hs_note_body`. A note containing "urgent," "ASAP," "deadline," or "budget approved" then earns +15 in the urgency dimension.